A project manager wants to set up the next two-week block of work before the team has agreed on dates or an aim. In Canopy, the app described by the build plan in Anthropic's archived `riv2025-long-horizon-coding-agent-demo` repository, such a block is a sprint, and the Zod schema for creating one allows those gaps:

```typescript
export const CreateSprintSchema = z.object({
  projectId: z.string().uuid(),
  name: z.string().min(1).max(100),
  goal: z.string().optional(),
  startDate: z.string().datetime().optional(),
  endDate: z.string().datetime().optional(),
});
```

Only `projectId` and a `name` of 1 to 100 characters are required; `goal`, `startDate` and `endDate` are optional. The full `SprintSchema` adds `status`, which defaults to `'future'` (the other values are `'active'` and `'completed'`), an optional `completedAt` datetime, and `velocity`, a number that defaults to 0.